**Claude writes code well, so in my Agent Skill I just ask it to generate the form validation logic each time. Any reason to change that?**

Yes. For deterministic operations, bundle a script. Write `validate_form.py` once and include it in the Skill instead of asking Claude to produce validation code. Even when Claude could write the script, a pre-made one is more reliable than generated code, keeps results consistent across uses, and saves the time spent on code generation. It saves tokens as well: Claude can run it through bash without loading its full contents into context, so only the output counts. Word the instruction so that it's clear Claude should run the script.